Working in two Claude Console workspaces from the `ant` CLI calls for two sign-ins, because no token from an interactive sign-in reaches more than one workspace. Each sign-in is stored under its own name, and you move between those names as the work requires. The browser offers a workspace picker, which passing `--workspace-id` skips. These stored sign-ins are named profiles, created with a command such as `ant auth login --profile other-ws`.